Someone who wants Claude to have notes on how pyvar's storage is put together can find them in a marketplace plugin. Three pieces of that architecture are named in the plugin's listing: Redis serving as a cache, PostgreSQL with SQLAlchemy as the database layer, and S3/MinIO as a Parquet object store. The plugin covering these in the Claude marketplace is called Pyvar Arch Storage.